Residents of a condominium ask a chatbot whether they may install a satellite dish or keep a second dog, and Claude answers from the association's bylaws. Board members want every answer tied to the text it came from. The developer's workaround tells Claude to append a quote, then runs a text search to guess where that quote sits.

Citations is the Claude API capability for this. Launched on January 23, 2025, it allowed Claude to provide source attribution for information, meaning an answer can indicate the material it draws on. That matches the board's request directly, so the developer can use citations in place of the quote-and-search routine. On the same date, the Messages API also added support for plain text documents and custom content documents, which gives the bylaws a way in as documents.